To learn how a plugin marketplace's latest synchronization went, a Claude Enterprise administrator checks for one of six values. Four of them mark failures: `failed_content`, `failed_transient`, `failed_auth` and `failed_limits`. The other two are `success` and `in_progress`. A `null` means that no synchronization has been attempted yet, which is the permanent state of a marketplace with `source` set to `manual`. The Plugins API reports this on the `plugin_marketplace` object as `sync_status`.